**Why a biweekly MCP authorization meeting may not happen**

A reserved time every two weeks does not guarantee a meeting for Model Context Protocol (MCP) authorization contributors. If too few items are lined up, the cancellation is posted in the agenda thread in `#auth-ig`, and the time slot is kept for the following occasion. When enough material exists, 45 minutes go to pitching problems, reporting on SEP proposals or ext-auth drafts, showing prototypes and reference implementations, or sharing deployment and interoperability results. This agenda-driven meeting is the Auth IG Call of the MCP Authorization Interest Group.